**Q: I added a connector to one of our directory groups in Claude for Government. Most of the group has it, but a couple of people don't. They're definitely members. What's going on?**

Membership alone doesn't guarantee delivery. In Claude for Government, only one group's settings apply to each person, and connectors (links between Claude and an external service's MCP server) are part of those settings. Someone who belongs to more than one directory group may be getting a different group's settings, and in that case the connector you added for this group doesn't reach them. Check whether the people who are missing it also belong to other groups, and which group's settings are the ones that apply to them.